A hotel booking assistant should stop offering room changes once a guest has checked in. The developer's approach is to leave that function out of the `tools` list on later requests. On Claude Sonnet 5.6, the model still tries to call it now and then.

Dropping a tool from the request in the middle of a conversation counts as an edit to earlier turns, and Claude Sonnet 5.6 can return errors for such edits. Even in cases where no error comes back, the model might go on calling the missing tool, which is the symptom here.

The Claude API has a purpose-built way to retire a tool: the `tool_removal` block, which is in beta. The developer should use a `tool_removal` block to take away the room-change tool at check-in, and stop deleting its definition from the request.